Players of a murder-mystery party generator sometimes hit a dead end when Claude Fable 5.2's safety classifiers decline a plot request with `stop_reason: "refusal"`. The developer wants a second model to try before the app shows an apology.

Claude Platform calls this fallback: retrying a refused request on another model. There are three ways to do it. Server-side fallback performs the retry on the server, and it is in beta on the Claude API and Claude Models on Google Cloud (Anthropic managed). The SDK middleware is the second route. The third is retry logic that the developer writes.

This app calls the Claude API, so the beta server-side option is open to it. A deployment on another platform would choose between the SDK middleware and its own retry. Claude Fable 5.2 has a defined list of permitted fallback models to check.